The `metadata.user_id` field in the request body of a model call is included or omitted by a self-hosted Claude Managed Agents server according to the call's destination. It is included for the Claude API, for Microsoft Foundry, and for a model gateway that accepts the same requests as the Claude API. It is always omitted for Amazon Bedrock, for Claude Models on Google Cloud (Google managed), and for a model gateway with another request format.